A compliance analyst taking over from a departing colleague wants to open the actual record of outstanding policy gaps and see what each entry holds.

For the gap-surfacer skill in the regulatory-legal plugin of Anthropic's claude-for-legal repository, that record is `~/.claude/plugins/config/claude-for-legal/regulatory-legal/gap-tracker.yaml`. An entry looks like this:

```yaml
gaps:
  - id: GAP-001
    requirement: "[what the reg requires]"
    regulation: "[name + cite]"
    policy_affected: "[name or 'new policy needed']"
    gap_type: "partial"
    owner: "[name from policy index]"
    owner_slack: "[Slack user ID or handle, if known]"
    opened: 2026-03-01
    due: 2026-06-01
    status_verified: true
    status: "open"
    notified: false
    resolution: ""
```

Two fields tell her where her colleague left off. `notified` is set to true after the assignment notification has been sent to the owner, and `resolution` is filled in when the gap is closed. An empty `resolution` is normal for a gap still open.